**`fileId` and `method` in an upload target for Claude**

An upload target tells Claude where to send a user's file for a tool on a remote MCP server, under the experimental extension `io.modelcontextprotocol/files`. Its `fileId` takes the `id` of the file from the tool call's arguments. The `method` field selects the HTTP verb: Claude uses `PUT` unless `method` is `"POST"`. When the MCP server itself receives the upload, the target should list `Content-Type: application/octet-stream`, which keeps the server's JSON parser from touching the body.

```json
{
  "fileId": "file-1",
  "url": "https://upload.example.com/u/01JD3V7K2M?sig=...",
  "method": "POST",
  "headers": { "Content-Type": "application/octet-stream" },
  "credentials": "omit"
}
```